**In the Claude Enterprise flow, I expect a final "are you sure" checkbox after the key details. Is that where the CMEK acknowledgment comes?**

It comes earlier. To add an Azure Key Vault customer-managed encryption key (CMEK) on Claude Enterprise, open **Data and privacy** under **Organization settings** in claude.ai (`https://claude.ai/admin-settings/data-privacy-controls`) and find **Encryption keys**. Click **Add key**, enter a **Display name**, and select **Azure Key Vault**. The checkbox confirming that you have read the CMEK documentation is in that first dialog, before **Continue**. The key details and the **Add** button follow.

Make the decision before you start. Adding the key is permanent, it can't be removed or replaced, and it turns off or changes some features for every user. To trial CMEK, use a separate organization.